A practice profile has to exist before it can be adjusted. When the commercial-legal plugin's config file at `~/.claude/plugins/config/claude-for-legal/commercial-legal/CLAUDE.md` does not exist or still contains `[PLACEHOLDER]` values, the user is to be sent to setup with this message:

> You haven't run setup yet. Run `/commercial-legal:cold-start-interview` first — customize is for adjusting a profile you already have.

That check follows from reading the config together with the shared `~/.claude/plugins/config/claude-for-legal/company-profile.md`, which is the first step that the `/commercial-legal:customize` skill in Anthropic's claude-for-legal repository gives Claude.